**`SlackMarkdownConverter` in the Slack data analyst bot**

`SlackMarkdownConverter`, from the Python package `markdown-to-mrkdwn`, converts Markdown for posting in Slack. The Claude Cookbook's Slack data analyst bot runs the summary from its Claude Managed Agents session through `convert()` before sending it. If the converted text exceeds 3,900 characters, the bot cuts it there and appends "_(truncated)_", because Slack's text limit is about 4,000 characters.

```python
from markdown_to_mrkdwn import SlackMarkdownConverter

mrkdwn = SlackMarkdownConverter()
text = mrkdwn.convert(summary)
if len(text) > 3900:
    text = text[:3900] + "\n_(truncated)_"
app.client.chat_postMessage(channel=channel, thread_ts=thread_ts, text=text)
```